A volunteer who maintains a community theater's script-cue assistant sees that a new minor release of the `anthropic` crate is out. Opening night is Friday. His habit is to take minor upgrades without reading anything, on the theory that only major versions break code.

That theory doesn't hold for this crate yet. The Anthropic Rust SDK follows SemVer (semantic versioning, the rules that tie version numbers to compatibility) as Cargo defines it, at https://doc.rust-lang.org/cargo/reference/semver.html. The SDK is also in beta, and minor releases before version 1.0 can include breaking changes.

A move from one pre-1.0 minor release to the next may therefore require edits to his Rust code. He schedules the upgrade for after the show, when there is time to rebuild the assistant and run its tests.